A banker's spreadsheet specialist opens a valuation workbook and clicks into the what-if grids at the bottom. He expects Excel's built-in tool for such grids and finds an ordinary formula in every cell. He wonders whether this was intended.

It is intended if the workbook follows the dcf-model skill in Anthropic's anthropics/financial-services GitHub repository. The skill tells Claude that its three sensitivity tables are simple 2D grids and not Excel's "Data Table" feature. Each cell must hold a formula that performs a full DCF (discounted cash flow) recalculation for that cell's specific combination of assumptions. All 75 cells are to be populated programmatically using openpyxl, the Python tool that the skill uses for standalone .xlsx files. When Claude runs inside Excel through Office JS, the skill says to use Office JS calls instead, with the same principles applying. The specialist should expect a full recalculation formula in each of the 75 cells.